A data engineer at a logistics firm reaches Claude through her company's Amazon cloud setup, and she needs to say so when reporting a problem with Claude Code Action, the Claude Code action for GitHub PRs and issues. The action supports multiple authentication methods, and the bug report template in the anthropics/claude-code-action repository has a part headed "API Provider" for stating which provider is in use. It lists three options:

```
**API Provider**

[ ] Anthropic First-Party API (default)
[ ] AWS Bedrock
[ ] GCP Vertex
```

She marks AWS Bedrock. A colleague on Google's cloud would mark GCP Vertex, and someone using Anthropic's own API would choose Anthropic First-Party API, the option that the template labels as the default.